Checking m = 1, 2, 3 and finding that all blocks have rank 1 shows nothing if those values yield only 1×2 blocks, where rank 1 is forced. In this example the claim breaks at m = 4, the first value that produces a 2×2 block. A verifier should therefore identify why the small cases are easy, locate the parameter value at which the degeneracy ends, and confirm that the claim holds for at least one case past it. The math-olympiad plugin from Anthropic lists this in `verifier_patterns.md` as Pattern 17, "Test past the first nontrivial block".